A foundry's office manager watches a clerk click through the same old order screens every morning. She asks whether software could do the clicking and copy the numbers out, since the system offers no obvious other way in.

That approach is screen automation, Tier 6 on the seven-tier access ladder of the custom-connector skill in the Claude for Manufacturing plugin. The skill describes it as a last resort and places an approval gate in front of it. Tier 6 is "recommended against by default, not merely discouraged."

Nothing is built at that tier until the customer gives explicit, informed acceptance of its fragility. For the office manager, this means that Claude's default recommendation is against the idea, and that work at Tier 6 can begin only after she understands that the approach is fragile and clearly says she accepts it.